# Questions and answers: event types in List Events (Amazon Bedrock)

These answers concern the beta Managed Agents endpoint `GET /anthropic/v1/sessions/{session_id}/events` on Amazon Bedrock.

**Can a session on Bedrock be graded against a rubric?**
No. Outcomes are unsupported there, and sending `user.define_outcome` returns a 400 error. The response schema still describes the stored event: a file or text `rubric` that sets how grading works, and `max_iterations`, the number of evaluate-then-revise cycles before giving up, which is null when the input gave none.

**What is `BetaManagedAgentsUserToolResultEvent` for?**
The API reference defines it as a client-sent result of an agent-toolset tool execution. It is valid only on `self_hosted` environments, where sandbox-routed tools run on the client instead of the server. The Bedrock description of `agent.tool_result` adds that clients cannot send `user.tool_result` or `agent.tool_result`.

**How do messages between agents appear?**
The target thread's input stream gets `agent.thread_message_received`, a delivery event, when the message arrives. The sender's output stream gets `agent.thread_message_sent`, an observability event, when the message goes out.

**Which problems does `session.error` cover?**
It reports trouble during session execution through 14 possible `error` variants. They include an overloaded model (reported after automatic retries have run out), a rate-limited model request, a model request that failed for some other reason, a failed connection to an MCP server, failed MCP authentication and a reached tool use limit.

**What should a client do with an error code it has never seen?**
It can match on just `retry_status` and `message`. Errors that are unknown or unexpected use the fallback variant, `BetaManagedAgentsUnknownErrorObject`.